For Zoom Quality Management, the classic OAuth scope list kept in the Zoom plugin's `classic-scopes.md` file names no associated APIs at all. The group, as it appears in the anthropics/knowledge-work-plugins repository, holds two scopes that each show only the description "Manage the interactions." One is `qm_interactions:write`, and the other is its admin counterpart, `qm_interactions:write:admin`.